**My agent loop has always executed the tool calls in the latest response. Anything to change now that turns can span several responses? And should the token go along with my results?**

Both points need attention. With Resumable Messages (beta, header `resumption-2026-10-08`), a Claude API turn can pause and resume, so its client tool calls may be spread over several responses. When `stop_reason` is `tool_use`, gather the calls from every response of the turn and run them, apart from skipped calls. The last response might hold no `tool_use` block at all.

Next, send a new `user` message with one `tool_result` per call that you ran. Keep `resumption` enabled on that request, but omit the token:

```json
"resumption": {"type": "enabled"}
```